Which Anthropic document holds the latest 3.5 addendum? It is one whose title and URL mention only the number 3. The addendum comes with the detailed documentation of the Claude 3 models at https://www.anthropic.com/claude-3-model-card, so a developer looking for it should open the document titled Claude 3 Model Card.